Priya runs a nightly research script built on the Claude Agent SDK for Python. Claude hands parts of the job to helpers that work in the background, the script sees the final result, disconnects, and two of the helpers' findings never appear. She has been adding a long sleep before closing the client.

The fix arrived in version 0.2.194 of the SDK, which added the `wait_for_background_agents` option. Normally the `ResultMessage` is the point where a script like hers stops reading. With the option enabled, `receive_response()` keeps reading after a `ResultMessage` for as long as background sub-agents are still running, and it yields each one's results as it finishes. Without the option, background work that Claude started could be silently lost when `disconnect()` is called. Priya can upgrade to 0.2.194 or later, enable `wait_for_background_agents`, drop the sleep, and call `disconnect()` once `receive_response()` is done.